A token counter that sums the numbers from every late-stage event of a Claude Messages API stream can overcount. A stream may hold several of the events that report top-level changes to the final `Message`, and the token counts in them are cumulative: a later total already includes what an earlier one reported. The event in question is `message_delta`, and the counts are found in its `usage` field.